# Questions about Claude Desktop versions in Claude for Government

Several **Product availability** settings on the admin portal's **Config** page depend on the Claude Desktop version that a member runs.

**Cowork is off, so why does one member still see it?**
Versions before 1.30096.1 can display Cowork while **Cowork in Claude Desktop** is off, but they do not run its tasks. The setting, on by default, lets members give Claude longer jobs (research, analysis, drafting documents) to work through on its own. Members who lose it cannot continue their Cowork tasks.

**Are "tasks" and Cowork the same thing?**
Yes, in Claude Desktop 19.28495.0 or later, "tasks" is the app's name for what the **Config** page calls Cowork.

**Which version honors Scheduled tasks?**
Claude Desktop 2.110.0 or later does, and the setting also applies to Claude Code. It is on by default and lets members have Claude run tasks on a schedule. Switching it off ends scheduling in Claude Code as well, such as `/loop`.

**What do designs and slide decks require?**
**Artifact types > Design** and **Artifact types > Slides** are beta, off by default, and need 6.6395.0 or later. They let members request and edit designs (mockups, posters, web pages) or decks with Claude. Turning one off blocks new ones and deletes nothing.

**When can Claude draw charts in a reply?**
**Inline visualizations**, off by default, needs 19.9903.0 or later. Claude can then draw interactive charts, diagrams, and question forms without asking first. They run on the member's computer, can contain links, and lack network access by default. At most they reach cdnjs, jsDelivr, unpkg, esm.sh, and Google Fonts, each only if **Allowed network hosts** permits it.